A radio station's playlist-notes tool has run on `claude-haiku-4-5-20251001` for a long while, with `claude-opus-4-7` handling longer rewrites. Producers now want Claude to correct the notes files directly, and the developer fears that this forces a move to a newer model generation.

It does not. The feature she needs is the text editor tool on Claude Platform, which lets Claude view and modify text files, and these Claude 4-series models support it:

- `claude-opus-4-8`
- `claude-opus-4-7`
- `claude-opus-4-6`
- `claude-opus-4-5-20251101`
- `claude-sonnet-4-6`
- `claude-haiku-4-5-20251001`

Both of the station's models are on that list. She keeps the existing `model` values and adds the tool definition to `tools` in her Messages API requests:

```json
{
  "type": "text_editor_20250728",
  "name": "str_replace_based_edit_tool"
}
```

Her code then runs the view and edit commands that Claude sends, because the tool is client-side.